A packaging designer closed his design app before lunch. On returning, he asks Claude to continue some automated layer work and finds that the connection to the app is not available.

The cause lies in how the Affinity MCP server works. This server, which links Claude to the Affinity by Canva desktop app, runs locally on the user's device. It is only active when both Claude desktop and Affinity are running, so closing either program leaves it inactive. The designer needs to open Affinity again and keep Claude desktop running alongside it.

A second condition is worth checking at the same time. The Claude marketplace listing for Affinity says that users need to stay up to date with the latest version of the Affinity desktop app, so an older installation should be updated.